**Up to 100 presses from one call**

One computer use call from Claude can ask for the same key to be pressed anywhere from 1 to 100 times. The count is optional, which makes it easy to overlook while migrating to `computer_toolset_20260801` on the Claude API. An executor that ignores unrecognized input fields performs a single press even when the call asked for ten. The field that the handler for the `key` member must read and honor is `repeat`.